**Q: While building a skill with skill-creator, I assumed Claude would hand the test runs over to `/skill-test`. Isn't that how it works?**

It isn't. The skill-creator skill in Anthropic's `anthropics/claude-plugins-official` repository explicitly tells Claude not to use `/skill-test` or any other testing skill when running and evaluating test cases. The skill-creator lays out its own steps for that work.

It also treats those steps as one continuous sequence and instructs Claude not to stop partway through. The sequence starts by spawning the with-skill and baseline runs, then moves through drafting assertions, capturing timing data, and finally grading, aggregating and launching the viewer.